**What's the `curl -v` of the `ant` CLI?**

*Long-time curl user. When a call surprises me I want the wire-level exchange, and I'd hate to rebuild each Claude API request by hand to get it.*

Use `--debug`. It is a global flag, meaning that any `ant` command accepts it, whichever resource and action you are calling. With the flag on, the CLI writes the exact HTTP request it sent and the HTTP response it got to stderr. API keys are redacted in that output.

```bash
ant --debug models list
```

Rerun the surprising command unchanged except for the added flag, and read the exchange there. Since the trace goes to stderr, redirecting standard output won't capture it.